**Decision Guide: Does Your Claude Application Need Tool Use?**

Tool use lets Claude reach information in the outside world by asking your application to fetch it. The feature widens what Claude can do beyond the knowledge it gained in training. Use the questions below to decide whether your project calls for it.

**Do answers depend on information that did not exist when Claude was trained?** If so, add tool use. It delivers real-time data to Claude, so replies rest on the most up-to-date information available. Today's weather is a typical case.

**Does the needed information live in another system?** Tool use connects Claude to databases, APIs and other services. When the answer sits in one of those places, your server retrieves it and hands it to Claude.

**Do you want the data request to be specific?** Tool use gives the interaction structure. Claude knows precisely which information it needs and how to ask your application for it, so your code has a definite request to act on.

**Does the product need reasoning and current information together?** This combination is where tool use fits best. Claude stops being a static knowledge base and becomes a dynamic assistant that operates on live data and external systems.

| Your need | Benefit of tool use |
|---|---|
| Data newer than Claude's training | Real-time information |
| Records held in a database or API | External system integration |
| Answers that reflect the latest information | Dynamic responses |
| Clear requests for data | Structured interaction |

When a question can be answered from Claude's training data alone, none of these needs arises.